**My script restarts a long-running Claude Code agent with `CLAUDE_CODE_RESUME_INTERRUPTED_TURN=1` so unfinished turns continue. What stops it from acting on a days-old request?**

By default, often nothing. Add `CLAUDE_CODE_RESUME_INTERRUPTED_TURN_MAX_AGE_MS` (Claude Code v2.1.211 or later), which is how old, in milliseconds, the last transcript message may be for the interrupted turn to continue on resume. It is meant for restart scripts like yours, to keep Claude from working on a stale prompt.

```bash
export CLAUDE_CODE_RESUME_INTERRUPTED_TURN=1
export CLAUDE_CODE_RESUME_INTERRUPTED_TURN_MAX_AGE_MS=1800000
```

That example allows 30 minutes. With the variable unset or `0`, most turns continue regardless of age; the exception is a turn that ended in an API error, which gets a six-hour limit. A negative or non-numeric value results in a one-hour limit.